**Checking the GitHub access that a Claude Tag Bundle gives Claude**

An organization can read which GitHub repositories a Claude Tag Bundle opens to Claude, whether for writing or read-only, with each repository under the name it has now. The result may not cover all the access the Bundle holds. Repositories of a personal account are missing from it, as is any access Claude's GitHub App is currently unable to use. The beta organization API calls this request Get Bundle Repositories:

```
GET /v1/organizations/claude_tag/bundles/{bundle_id}/repositories
```